**Q: I added `prStatusFooterEnabled` and `leftArrowOpensAgents` to `~/.claude/settings.json` and nothing changed. Every Claude Code setting goes in settings.json, right?**

Not every one. Claude Code keeps a short group of keys, called global config settings, in `~/.claude.json` instead, and it ignores them in a `settings.json` file. Both of yours are in that group, along with `externalEditorContext` and `showNotificationPreviews`. Move them over:

```json
{
  "externalEditorContext": true,
  "leftArrowOpensAgents": false,
  "prStatusFooterEnabled": false,
  "showNotificationPreviews": false
}
```

In order, these values show Claude's last response in the `Ctrl+G` external editor, turn off the `←` shortcut to agent view, hide the pull request badge in the prompt footer, and make terminal desktop notifications generic. `showNotificationPreviews` requires Claude Code v2.1.348 or later, and its previews are rolling out gradually.